Paying on time or early in at least 75% of invoices earns a customer the label `good-payer`. Late payment on 25–50% of invoices gives `occasionally-late`, a label that also covers anyone with fewer than 3 invoices on record. Being late on more than 50% of invoices gives `repeat-late`. A payment counts as on time if it arrived on the invoice due date or earlier. These thresholds are the customer scoring criteria of invoice-chase, the skill in Anthropic's Small Business plugin that picks a tone for overdue-invoice reminders.